**Q: Our Claude summarization eval isn't hitting 100%. Should we hold the project until it does?**

A perfect score is the wrong yardstick. The Claude Cookbook guide "Summarization with Claude" (August 2024) says to benchmark Claude's summaries against how well you could perform this complex task yourself, not against 100% accuracy. So the comparison to make is between Claude's summary of a legal document and the one a person on your team would produce. For perspective, the guide's recorded Promptfoo run compared Claude 3.5 Sonnet with Claude 3 Haiku on notional data. The best performer, Claude 3.5 Sonnet, had a 66% pass rate across all evals, with 3 failed tests out of 45, where one failed test marks a prompt as failing. The guide treated that result as a starting point for further improvement.